**Plate reader field mapping in the instrument-data-to-allotrope skill**

The field classification guide in the instrument-data-to-allotrope skill, part of the Bio-Research plugin in anthropics/knowledge-work-plugins, pairs five plate reader fields with Allotrope Simple Model (ASM) fields. Well becomes `location_identifier`, Sample Type becomes `sample_role_type`, Absorbance/OD becomes `absorbance`, Fluorescence becomes `fluorescence`, and Plate ID becomes `container_identifier`. The guide notes that its instrument mappings are derived from the Benchling allotropy library, and that the parser code for a specific instrument is the authoritative reference.